A market research product draws a timeline of a lead agent handing work to helper agents. On some rows the arrows point backward, because the code treats every "sent" event as coming from the lead.

In a Claude Managed Agents (beta) multiagent session, direction is relative to the thread whose stream carries the event. `agent.thread_message_sent` means that this thread sent a message to another thread. `agent.thread_message_received` means that a message from another thread arrived on this one.

On the primary thread, the sender in `agent.thread_message_sent` is the agent that the session runs, passing a task or follow-up message to another agent. There, `agent.thread_message_received` means another agent sent it a report or question. On a helper's stream, "sent" refers to the helper's own outgoing message. The timeline should record which stream each event came from before drawing its arrow.